**Q: Are Agent Skills in the Claude API a closed set? None of the four I found matches my field.**

No. The four you found (`pptx`, `xlsx`, `docx`, and `pdf`) are the pre-built Skills that Anthropic provides, and they give Claude expertise with PowerPoint, Excel, Word, and PDF files. You can also author custom Skills that carry expertise from your own domain. To see how that is done, open the Agent Skills Cookbook, which has worked examples of building your own Skills: https://platform.claude.com/cookbook/skills-notebooks-01-skills-introduction. If your task is producing a common office file, a pre-built Skill may be enough. When the knowledge Claude needs is specific to your field, a custom Skill is the route to take.